`anthropic.MessageNewParams` carries the request that a manual tool-use loop in the Claude Go SDK sends on every pass of its `for` loop. It sets `Model`, `MaxTokens`, `Messages` (the history) and `Tools`, and it is handed to `client.Messages.New`. Before the loop begins, `anthropic.NewClient()` creates the client and a first user message starts the history.

```go
client := anthropic.NewClient()
messages := []anthropic.MessageParam{
    anthropic.NewUserMessage(anthropic.NewTextBlock("What is 2 + 3?")),
}
for {
    resp, err := client.Messages.New(context.Background(), anthropic.MessageNewParams{
        Model:     "claude-opus-5-6",
        MaxTokens: 16000,
        Messages:  messages,
        Tools:     tools,
    })
    if err != nil {
        log.Fatal(err)
    }
    messages = append(messages, resp.ToParam())
    // check resp.StopReason, run tools, or break
}
```